**The four calls a product-legal launch review can make**

Clear to ship, Ship with conditions, Blocked pending X and Needs escalation are the four possible calls on a reviewed launch. The chosen one comes directly after a single paragraph answering two questions: can this ship, and what has to happen first? Paragraph and call together appear under the "Bottom line" heading of the memo template that the launch-review skill uses when no house format is specified. That skill is part of the product-legal plugin in Anthropic's claude-for-legal repository.